**A few slides per request**

A big slide edit is a step that PowerPoint has to run to completion, and other actions can stall while the app is busy. Splitting a big job into smaller requests reduces slowdowns. For a large presentation, that means limiting each request to a few slides and then moving on to the next few. This is the way to ask Claude for M365 for changes across a long PowerPoint deck.